# Design note: storing mixed activity types from the Compliance API

**Context.** A reporting job copies events from the Claude Compliance API feed, `GET /v1/compliance/activities`, into a database. The `data` array mixes many activity types, each with its own extra fields. Two types show how much the shapes differ.

**Type A, `workspace_spend_limit_updated`.** The `WorkspaceSpendLimitUpdated` object records a change to the amount of a workspace-level API spend limit. Apart from its amounts, it may include `workspace_id`, `tagged_spend_limit_id`, `limit_action`, `organization_id` and `organization_uuid`, each optional and each a string or null. It may also include `created_at`, an optional string, and `request_source`, which is optional, nullable, and limited to `"admin_api"`, `"console"` and `"unspecified"`.

**Type B, `abuse_decision_received`.** A sample of this activity carries `actor`, `decision` (with the value `"blocked"`), `id`, `abuse_session_id`, `created_at`, `organization_id`, `organization_uuid` and `type`.

**Decision.** Fields that both types have become columns: `id`, `type`, `created_at`, `organization_id` and `organization_uuid`. The `actor` object and the type-specific fields, such as `decision` or `workspace_id`, go into a JSON column.

**Details.**

- The shared columns accept null, since these fields are optional on the spend limit activity.
- `created_at` arrives as text shaped like `"2019-12-27T18:11:19.117Z"`. The job parses it into a timestamp and keeps the fractional seconds.
- For `request_source`, the string `"unspecified"` is stored as received and is not merged with null, so the table preserves what the feed returned.
- A job that needs only spend limit changes can name that type in the `activity_types[]` query parameter, which cannot be combined with `exclude_activity_types[]`.